A team may want a Slack channel's Claude Tag configuration wiped but its sessions and memory preserved. With the beta Claude Tag API, for Claude Enterprise organizations only, the way to get that is to clear the settings individually, leaving out a reply mode because it can't be cleared. A `runner_pool_restricted` response calls for a second try that omits the environment setting. Whether Claude is on is inherited afterward, and the channel's own Claude Tag Bundle attachments come off only when each one is detached. This procedure is a channel reset.